**Q: We handle support tickets and customer feedback in Featurebase. I assumed there'd be no way to hook that up to Claude without building something ourselves. Is that right?**

That assumption is mistaken. The Claude marketplace lists a plugin called Featurebase, and its listing describes its purpose this way: "Connect Claude to Featurebase for customer support, feedback, CRM, tickets, and help center workflows." Your tickets and feedback are two of the five areas named there, alongside customer support, CRM (customer relationship management) and help center work. The plugin's page is at claude.com/marketplace/plugins/featurebase, and it carries an "Add to Claude" link that opens in a new tab.